Working across several systems from a single place is the purpose of the tool connections in Claude for Nonprofits. Anthropic names Blackbaud, Benevity and Candid as examples of plugins specific to nonprofits, and it lists Salesforce and an organization's productivity suite as other tools that Claude can be connected to under the offering.